**Having the script, not the request's URL field, fetch the picture**

A Python program can retrieve a JPEG itself and hand Claude Opus 5.6 the encoded result. It reads the `.content` of an `httpx2.get` call, runs it through `base64.standard_b64encode`, and applies `.decode("utf-8")`. The resulting string fills `data` in an image block, which makes this the Messages API's `base64` source type.

```python
import anthropic
import base64
import httpx2

image_url = "https://platform.claude.com/docs/images/vision-example.jpg"
image_data = base64.standard_b64encode(httpx2.get(image_url).content).decode("utf-8")
source = {"type": "base64", "media_type": "image/jpeg", "data": image_data}

message = anthropic.Anthropic().messages.create(
    model="claude-opus-5-6",
    max_tokens=1024,
    messages=[
        {
            "role": "user",
            "content": [
                {"type": "image", "source": source},
                {"type": "text", "text": "What is in the above image?"},
            ],
        }
    ],
)
```